**Hooks stopped applying after renaming a project folder**

Renaming or moving a project folder can leave Claude Code no longer applying that project's settings, such as its hooks. Starting with version 2.1.361 on January 6, 2027, Claude Code warns you when this happens. The fix is included in the warning itself: a `/cd` command that brings the settings back into effect.